Staff in marketing, sales and operations at a furniture retailer have all asked for Claude. The head of workplace technology wants them to log in with their company accounts, wants administrators to manage access, and would like the cost to arrive through AWS.

Claude Enterprise in AWS Marketplace covers these points. Anthropic describes it as the full Claude Enterprise product, with SSO (single sign-on, one company login), admin controls, and native integrations. Both seats and usage are billed through AWS.

Among the four paths in Anthropic's webinar "Enterprise Transformation with Claude on AWS: Paths to Production", this is the one that a company rolls out as a full product. The webinar lists the number of people who need access across a company as one of the factors in choosing a path to Claude on AWS.